**Which server is this token for, and until when? (Managed Agents, Ruby SDK)**

A vault credential for OAuth in Claude Managed Agents records the MCP server that it belongs to and the moment at which its access token expires. A token for Slack's MCP server that expires at midnight UTC on April 15, 2026 is described by the address `"https://mcp.slack.com/mcp"` and the timestamp `"2026-04-15T00:00:00Z"`. In Ruby, the address is the value of `mcp_server_url` and the timestamp is the value of `expires_at`, both inside an `auth` hash whose `type` is `"mcp_oauth"`.

```ruby
# keys inside auth: {type: "mcp_oauth", ...}
{
  mcp_server_url: "https://mcp.slack.com/mcp",
  expires_at: "2026-04-15T00:00:00Z"
}
```